Zoom Mail's core Messages endpoints are paired with granular OAuth scopes in the Zoom plugin's reference file `granular-scopes.md`, in Anthropic's knowledge-work-plugins repository. Creating an email uses `email:write:msg`, getting one uses `email:read:msg`, and listing emails from the mailbox uses `email:read:list_msgs`. Sending out an email uses `email:write:send_msg`, deleting one uses `email:delete:msg`, and updating one uses `email:write:modify_msg`. Each of the six also appears with an `:admin` suffix.